"I sent it to the organization yesterday. Is there anything you need to do?" An ecologist put this question to Priya, the IT administrator who is an Owner of their institute's Claude Enterprise organization. He had selected **Publish to org** on a plugin, a bundle of several skills with the connectors they use, for processing field-sensor readings.

Priya's organization has **Publishing** set to **Requires review** in **Organization settings > Policy**, so his request needs an Owner's approval. On Team and Enterprise plans that require review, the Owner opens the member's request in **Organization settings > Requests**, selects **Approve**, and confirms. One task remains after that: Priya finds the published copy in **Organization settings > Plugins** and sets its **Default access**. In organizations whose settings have one **Plugins & skills** page, the request is handled on that page's **Requests** tab.